**Managed settings in Claude Code**

Managed settings are the part of Claude Code's settings hierarchy that takes precedence. Administrators deliver them through managed sources such as server-managed settings, a `managed-settings.json` file, an MDM profile or the registry. Some keys work only at this level: `allowManagedMcpServersOnly`, which locks the MCP allowlist to managed sources, has no effect in other scopes. Other keys can be set in any scope, so users are still able to block MCP servers with `deniedMcpServers` entries in their user settings.